**Q: I'm building a quality dashboard on the Zoom Video SDK for Linux. Which statistics structs carry latency and packet loss, and which carry bitrate?**

A: Latency and packet loss are in the two session statistics structs. `ZoomVideoSDKSessionAudioStatisticInfo` holds `frequency`, `latency`, `Jitter`, `packetLossAvg` and `packetLossMax`. `ZoomVideoSDKSessionASVStatisticInfo` holds `frame_width`, `frame_height`, `fps`, `latency`, `Jitter`, `packetLossAvg` and `packetLossMax`. In both, `Jitter` has a capital J and the two packet loss fields are floats.

The `bps` field is in `ZoomVideoSDKVideoStatisticInfo` and `ZoomVideoSDKShareStatisticInfo`, which have identical fields:

```cpp
struct ZoomVideoSDKVideoStatisticInfo {
    int width;
    int height;
    int fps;
    int bps;
};
```